On Monday morning, a support lead wants to list tickets that nobody owns, those filed in the past week, and those that mention a certain phrase. The JQL-like filter syntax in the Canopy build plan has an expression for each. Canopy is the JIRA-like app specified in `prompts/canopy/BUILD_PLAN.md` in Anthropic's archived repository anthropics/riv2025-long-horizon-coding-agent-demo.

Fields such as project, type, status, priority, assignee, sprint, epic and labels are matched with `=`. The special value `EMPTY` means unassigned, and `ACTIVE` means the current sprint. The `~` operator on `text` runs a full-text search. Dates can be relative or absolute, and numbers can be compared.

```
status = "In Progress"
assignee = EMPTY
sprint = ACTIVE
text ~ "search term"
created >= -7d
due < 2024-01-15
storyPoints > 5
```